`/v1/organizations/service_accounts/{service_account_id}/workspaces` is the Claude API path for the workspaces of one service account. Add Workspace To Service Account sends `POST` to it, and List Workspaces For Service Account sends `GET` to it.

```
POST /v1/organizations/service_accounts/{service_account_id}/workspaces
GET /v1/organizations/service_accounts/{service_account_id}/workspaces
```

Admin API keys are not accepted for either request. Both require an OAuth access token with the `org:admin` scope.